Priya has joined a small logistics company whose search and monitoring already run on Elastic software. She works in Claude most of the day and wants to know whether a single add-on covers building on that platform.

The Elastic plugin is listed in the Claude plugin marketplace on claude.com, at https://claude.com/marketplace/plugins/elastic. Its listing describes it as an "Elastic plugin for Claude - skills, MCP servers, and a telemetry mod for building with the Elastic stack." The bundle therefore has three kinds of parts. The skills cover tasks such as cloud onboarding, cluster health diagnosis and query writing. The MCP servers, named Elastic and Elastic Docs, connect to Elastic's web addresses. The third part is the telemetry mod. Priya can get the plugin through the "Add to Claude" link on the listing page, which opens in a new tab.